**Plugin installs and invocations per day in the Claude API**

Two things can be asked about a plugin in an organization: whether it is being installed and whether it is being invoked. The Claude API's Analytics group covers both in one place, reporting per plugin for a given day and returning the data with pagination. That endpoint is Get Plugin Usage:

```http
GET /v1/organizations/analytics/plugins
```